**I can't find "Claude Code on the web" under that name anymore. My guess is it got renamed and left beta. Is that right?**

Yes. In an update dated September 23, 2026, Anthropic said that cloud sessions, previously known as Claude Code on the web, were generally available. The update listed Pro, Max, Ultra and Team users as having access. Enterprise users were included on a condition: they needed premium seats or Chat + Claude Code seats. The feature had first launched on October 20, 2025, in beta as a research preview for Pro and Max users.